**Memory stores on a self-hosted Claude Managed Agents sandbox: attach and forget, or is there setup on my end?**

Expect some setup. Using memory stores in self-hosted sandboxes (beta) involves three kinds of work: preparing the host, configuring sync, and handling read-only stores and conflicts.

Anthropic stores the memory stores, and your sandbox holds a copy for the session. When your environment worker, the process on your infrastructure that serves the queue, claims a session, it downloads that session's memory stores along with the agent's skills.

`memory_store` is also the only resource type that self-hosted sandboxes support. A session on a self-hosted environment that includes a `file` or `github_repository` resource is rejected with a 400 error, and scheduled deployments targeting such an environment follow the same rule.